Before a TypeScript client executes one of its custom tools for a Claude Managed Agents session, it needs three things: which tool the agent called, with what input, and whether running it is permitted. Those values are `event.name`, `event.input` and `event.evaluated_permission`. All three arrive on one event in the session stream, `agent.custom_tool_use`, so seeing the event is not by itself a reason to run the tool.

```typescript
if (event.type === "agent.custom_tool_use" && event.evaluated_permission === "allow") {
  // callTool is a function you write
  const output = await callTool(event.name, event.input);
}
```